After acquiring a small studio, an animation group notices that its curl script for Claude costs per project now returns `400`. The script uses the parent organization's key and reads the new studio's organization along with the older ones.

In the Usage and Cost Analytics API (project reports are in beta, header `analytics-usage-cost-2026-08-24`), a parent key's request that groups or filters by project fails when any organization that it reads lacks access to project tags. If the new studio is the one without access, the script should list the other organizations in `organization_ids`.

| Client | Name |
| --- | --- |
| curl | `organization_ids[]` |
| Java | `organizationIds` |
| PHP | `organizationIDs` |
| C# | `OrganizationIds` |
| Go | `OrganizationIDs` |

Listing them removes this error only. The remaining rules for parent organizations still apply to the request.